One external service may expect a secret in a request header, while another expects it in the request body. Claude Managed Agents handles either case for environment variable credentials stored in a vault: the value is substituted at egress, when the agent's request leaves, into headers, into the body, or into both places. The credential setting that makes this choice is `injection_location`.